Authoring, discovering, scaffolding, deploying, testing, and optimizing .agent files are the six tasks that one plugin in the Claude marketplace on claude.com lists as its purpose. The description reads "Agentforce Agent Development Life Cycle — author, discover, scaffold, deploy, test, and optimize .agent files". The plugin that carries this description is called ADLC.